**What an LBO tax formula may point to**

Two references are enough for a tax formula in a leveraged buyout model: the income line being taxed and the tax rate. Links to unrelated parts of the workbook, such as a debt schedule, do not belong in it. Losses raise a separate question to think through, which is whether the model treats them as creating tax shields or disregards them. These points come from the lbo-model skill that Anthropic provides for Claude in the model-builder agent plugin of its financial-services GitHub repository.